The `--workspace-id` flag of `ant auth login` binds a named profile straight to one Claude Platform workspace. A profile is a saved login of the Anthropic CLI, chosen with `--profile <name>` and created during login if it doesn't exist yet. Without `--workspace-id`, the browser shows a picker for the organization and workspace; with it, the picker is skipped.

```sh
ant auth login --profile <name>
ant auth login --profile <name> --workspace-id wrkspc_01...
```